Information on who can access and control account data reaches Claude for Education users at the start. These details matter because the university's designated Primary Owner manages each account and its data under the university's partnership with Anthropic. Users receive them when their Claude for Education account is set up.